An agent loop on the Claude API can become much cheaper while its requests stay exactly as long as they were. The full conversation keeps going out with each turn, but the portion that was previously cached no longer bills at the base input price. It bills at a small, model-specific fraction of that price, known as the cache-read rate. The feature responsible is prompt caching, which lowers the charge for resent content and does not stop the resending.